**Q: I'm a biostatistician. My understanding is that the clinical-trial-protocol-skill ships its own sample size code, with tests. Correct?**

Correct. Anthropic's clinical-trial-protocol-skill, which generates clinical trial protocols for medical devices or drugs, has a `scripts/` directory with two utility files:

```
scripts/
├── sample_size_calculator.py        # Statistical power analysis
└── test_sample_size_calculator.py   # Unit tests for the calculator
```

The first, `sample_size_calculator.py`, performs the statistical power analysis. The second, `test_sample_size_calculator.py`, contains the calculator's unit tests. For its sample size calculations the skill lists scipy >= 1.11.0 and numpy >= 1.24.0 as Python dependencies, and it stores the statistical sample size calculation in `02_sample_size_calculation.json` inside the `waypoints/` directory, where all of its analysis data is kept.